**Last-call message and elapsed-time clock: placement compared**

The last-call message (a warning that the next call before a call cap is the final one) and the elapsed-time clock (a note of how long the task has run) can each be delivered in a Claude API loop as a new message. Their in-message forms differ in position. The last-call text is added at the end of each tool result on that turn, while the clock is added at the end of the newest user message. Some models read harness text inside or straight after a tool result as a possible prompt injection, so check the target model's migration guidance first.